`contact_center:read:team:admin` is the granular OAuth scope for reading team data in Zoom Contact Center. According to `granular-scopes.md`, the scope reference in the Zoom plugin of Anthropic's knowledge-work-plugins repository, this one scope covers all six read endpoints of the Teams API: Get a team, List teams, List team's parent teams, List a team's child teams, List team agents and List team supervisors. None of these list endpoints has a separate scope of its own.